**Briefing: Claude profiles reach Max plans (December 15, 2026)**

**What changed.** On December 15, 2026, Anthropic announced in the Claude changelog that Claude profiles and usernames had become available on Max plans as well as Ultra plans. The entry, titled "Claude profiles now available on Max plans," carried a Beta label. Its practical effect was that Max subscribers could set up a profile of their own.

**What the feature is.** A Claude profile is a page that belongs to one user and carries that user's shared artifacts. It comes paired with a username, written as an @name. The user picks this name, and it is unique. The two parts work together: a subscriber chooses an @name and then shares artifacts on their own profile. Anthropic filed the announcement under the product Claude and the feature Artifacts.

**Who has it.** Profiles and usernames are included with two plans, Max and Ultra. The changelog entry lists the account type as Individual.

**Status.** Both profiles and usernames are in beta, and the label applies on each plan. In Anthropic's words, "Claude profiles and usernames are in beta on Max and Ultra plans." Extending the feature to Max widened the group of subscribers who can use it, while the feature itself stayed in beta.